Setup of the Candid connector on Claude Team and Enterprise plans is done by an organization owner. The connector, currently in beta, gives Claude access to Candid's data on nonprofits and foundations. The owner follows four steps:

1. Navigate to Admin settings > Connectors.
2. Select Browse connectors.
3. Search for Candid and select it.
4. Select Add to your team.